**Connectors added to existing Claude Team organizations in November 2026**

*Q: We've had our Claude Team organization for a good while, and I was sure only an owner could put connectors on it. Now there are some that none of our owners remember adding. Where did they come from?*

They may have come from Anthropic. In November 2026, Anthropic added connectors, the links between Claude and apps or services, to some existing Team organizations. It did not apply to all of them.

Open Organization settings > Connectors to check which ones your organization has. You can remove a connector from the same place. A connector being enabled doesn't automatically grant access to anyone, because each member still needs to authenticate individually before using it.